Unexpected API charges can appear for someone who runs Claude Code and assumes that their Pro, Max, Ultra, Team, or Enterprise subscription is paying for it. One cause is an API key stored in the system's environment. Claude Code authenticates with that key in place of the subscription, so the plan's included usage goes untouched while API usage is billed. The variable to check for is `ANTHROPIC_API_KEY`.